# One organization-wide key, two theatre projects

A theatre company has separate Claude Platform workspaces for its box-office helper and its script-notes tool. A freelancer writing both in Rust was given a personal API key scoped to the whole organization, and she is unsure how a request says which project it belongs to.

The workspace ID travels in the `anthropic-workspace-id` request header. Set it when the API key is a personal key or a service account key that is scoped to the organization, as hers is.

The Anthropic Rust SDK, which is in beta, has a per-request option for selecting the workspace. Calls to the Claude API from the box-office helper can therefore name one workspace ID while calls from the script-notes tool name the other, using the same key.